To ask whether a planned AI practice fits the current AI policy, a user of the ai-governance-legal plugin passes a description of that practice as the argument, which selects direct query mode:

```
/ai-governance-legal:policy-monitor "We want to use AI to automatically flag expense reports for review"
```

To review past outputs for drift instead, the user leaves the argument off or passes `--sweep`; a scheduled trigger also selects sweep mode. Both behaviors belong to the policy-monitor skill in Anthropic's claude-for-legal GitHub repository.